# Troubleshooting: "Resource temporarily unavailable" in Claude Code self-hosted sessions

**Applies to:** runners in Claude Code self-hosted environments (public beta, Team and Enterprise plans).

**Symptom:** commands, builds, or tests fail with `Resource temporarily unavailable`, the standard message for `EAGAIN`. The kernel returns it when sessions reach a process and thread limit.

**Was a cgroup limit hit?** A cgroup's limit is held in its `pids.max` file. Search the host's kernel log, for example with `dmesg`, for a line that has a cgroup's path and this text:

```text
cgroup: fork rejected by pids controller in
```

Search the whole log rather than its tail. The kernel writes the line only on the first refusal in that cgroup.

**Which value applies?** Work on the host rather than in the container. Find the runner's process ID with a tool such as `ps`, then read `/proc/<pid>/cgroup`. If a line contains `:pids:` (cgroup v1), the runner's directory is `/sys/fs/cgroup/pids` plus the text after `:pids:`. If the only line starts with `0::` (cgroup v2), it is `/sys/fs/cgroup` plus the text after `0::`. Read `pids.max` there and in every directory above. The lowest number governs, and `max` means that level sets no limit.

**A limit nobody set, under systemd.** A unit without `TasksMax` gets `DefaultTasksMax`, by default 15% of the lowest of `kernel.pid_max`, `kernel.threads-max`, and the root cgroup's `pids.max`. Set `TasksMax` on the runner's unit to choose the value yourself. It applies to that unit alone and counts threads too.

**The per-user limit.** Check `ulimit -u` in the shell or service that starts the runner. It counts the threads and processes of everything on the host running as the runner's user ID, so other programs under that ID use it up as well. For a runner started as root you can rule it out, because it isn't enforced for root.